# Worked example: Claude Tag says it can't reach a connected service

Priya has just launched Claude Tag, which lets people mention `@Claude` in Slack. She wants `#support` to use an issue tracker through a connector, the link that gives Claude access to a service.

**First obstacle: Claude isn't in the channel.** At launch the console had shown "Couldn't add Claude to some channels. Add Claude from Slack instead." That message meant Claude Tag was on but Claude hadn't joined every channel she selected. She opens `#support` and runs:

```
/invite @Claude
```

**Second obstacle: "I can't reach…".** A teammate starts a thread, asks about a ticket, and gets that reply. Priya checks whether the connector applies to the channel. At `claude.ai/admin-settings/claude-tag` she opens the **Channels** tab under **Claude's access** and selects `#support`; had the channel not been listed, she would have selected its workspace. The **Claude's access** table there includes access inherited from wider scopes, and its **Inheritance** column names where each bundle, and each item outside a bundle, comes from. The tracker isn't in the table. She can add it to the channel, to its workspace, or to a bundle that applies there, and she chooses the channel.

**Third obstacle: the same thread still fails.** The teammate repeats the vague request and sees "I can't reach…" again. The thread began before the connector was added, and an existing thread isn't told about later additions. The connector does work there once the request names the tracker. Priya also runs the test in a fresh thread, which is the other way to confirm the fix.